**`requires_action` as the trigger for blanket approval**

`requires_action` is the `stop_reason.type` on a `session.status_idle` event when tool calls in a Claude Managed Agents (beta) session need your answer. A Python client can react by allowing each listed call, and can stop reading at `end_turn`:

```python
with client.beta.sessions.events.stream(session.id) as stream:
    for event in stream:
        if event.type == "session.status_idle" and (stop_reason := event.stop_reason):
            match stop_reason.type:
                case "requires_action":
                    for event_id in stop_reason.event_ids:
                        client.beta.sessions.events.send(
                            session.id,
                            events=[
                                {
                                    "type": "user.tool_confirmation",
                                    "tool_use_id": event_id,
                                    "result": "allow",
                                },
                            ],
                        )
                case "end_turn":
                    break
```

Restrict this loop to sessions that meet two conditions: they have no custom tools, and they don't run in a self-hosted sandbox.